# Walkthrough: Following the Reference Flow in the Zoom Plugin's Android Meeting SDK Guide

The partner-built Zoom plugin for Claude, found in Anthropic's knowledge-work-plugins GitHub repository, gives a reference flow for an Android app that uses the Zoom Meeting SDK. The flow has four stops, and the plugin's diagram lists one concern beneath each of them.

1. **Start at the Android UI.** User actions are listed here. In the plugin's layer model, the app UI layer is an Activity, Fragment or Compose wrapper.
2. **Move to the App Meeting Service.** The item listed under this stop is a session state store. The layer model has a related entry, the meeting orchestration layer, which is a state machine (a component that tracks defined states and the moves between them) spanning init, auth, join and start.
3. **Continue to the Backend Signature API.** Token/role policy appears under this stop. The layer model describes the backend signing service as responsible for "short-lived signature/JWT issuance", where JWT stands for JSON Web Token.
4. **End at the Zoom Meeting SDK.** Meeting callbacks are the item shown under the final stop.

Written on one line, the order is Android UI -> App Meeting Service -> Backend Signature API -> Zoom Meeting SDK. The UI therefore comes first, the SDK comes last, and two stops lie between them: the App Meeting Service and the backend API for signatures. The signatures or JWTs that the backend signing service issues are short-lived.